`model_request_failed_error` and `unknown_error` separate recoverable sessions from lost ones after you roll self-hosted Claude Managed Agents back to 0.16.x or earlier. Those releases can't always continue a session that the newer release served, so start a new session. A session that hits `model_request_failed_error` on every turn can continue after your next upgrade. Its message is `The block is bound to a different conversation` on the Claude API and `the model request failed with status 400` on other providers. With `unknown_error`, the session has ended and can't continue.